**Side effects of folding a subagent**

Folding, in Anthropic's single-agent-loop-kit, means replacing a subagent with a skill and tools inside the main agent. The change is aimed at one domain, but the kit's fold step describes two ways it can affect work outside that domain.

The first concerns handoffs. Some tasks run the folded subagent's work together with another agent's, so a result has to travel from one side to the other. A fold takes away one handoff, and the handoffs around it can end up worse. For that reason the kit has the trace of each such task opened whether it passed or failed, with a check that the id, the date or the eligibility result found by one side was really used by the other.

The second concerns neighbouring domains. After a fold, the main agent holds tools that the remaining subagents may also start from. Once it has a lookup of its own, it can answer a neighbouring question directly, working from less information than the subagent would have gathered, and it can stop delegating. In the kit's own example run, the sign of this was one rep failing out of several.

Detection depends on reading traces. The kit says to open those for tasks in domains that share a tool with the folded subagent, even the passing ones, along with any task that got worse and any task that appears under "Paths that changed" in the comparison of variants.

Two fixes are given for the neighbour problem. The tool description can state what the tool does not cover, or the neighbouring subagent can be folded or merged next. Whichever is chosen is done as its own variant.